The HTTP callback that returns signed assertions for short-lived model gateway tokens can receive metadata from a session. A self-hosted Claude Managed Agents server using the `oauth_exchange` credential supplier places the selected values under `session.metadata` in the body of its callback request. Those values come from the API caller exactly as written, which is why you should verify them against records that you keep. To pick the keys that get sent, use `inference.credentials.assertion.forward_metadata` (`CMA_INFERENCE__CREDENTIALS__ASSERTION__FORWARD_METADATA`).